`/deadlines --add`, in the legal-clinic plugin of Anthropic's claude-for-legal repository, logs a new deadline. It captures the case ID and name, practice area, type, a one-line description, the due date (with time and timezone if applicable), the deadline's source (for example a court order, a statute or a contract cure period) and the owner student responsible. Type is one of filing, hearing, statute-of-limitations, discovery, cure-period, response, notice or other. An `id` slug is generated automatically:

```
[case]-[short-desc]-[YYYY-MM]
```